Marisol runs a small translation agency, and her nephew wrote her a Python script that hands documents to Claude Code through the Python Agent SDK (`claude-agent-sdk`). Some mornings the script dies before any work starts because it cannot reach Claude Code, and its bare `except Exception` prints the same vague line for every problem.

The SDK has a dedicated exception for this case. It raises `CLIConnectionError` when the connection to Claude Code fails. That class subclasses `ClaudeSDKError`, the base exception for all SDK errors, so the script can catch the connection failure first and let the base class take the rest:

```python
async def main():
    try:
        async for message in query(prompt="Translate the draft into Spanish"):
            print(message)
    except CLIConnectionError:
        print("Could not connect to Claude Code")
    except ClaudeSDKError as e:
        print("Other SDK error:", e)
```

`CLINotFoundError`, raised when the CLI is not installed or not found, subclasses `CLIConnectionError`, so the first handler catches it too.